Long sessions fail after an upgrade of self-hosted Claude Managed Agents from 0.17.0 or earlier when compaction requests are refused along the way, whether by the inference provider, a proxy, or a model gateway. To prevent it, work out 60% of the context window for every model you use. Then enter each model ID with that number of tokens under `compaction.summary_triggers`.